**Catching a missed machine early**

A user who knows how many machines the plant has can spot an omission from a single sentence, such as "I read 23 machines and 4 unlabeled shapes, in 5 areas." For that reason the tally of machines, unlabeled shapes and areas comes before any other output once a floor plan has been read, and a total that disagrees with the plant's expectation gets checked first. This is step 2 of the floor-view setup in the `daily-production-report` skill of Claude for Manufacturing.